Every January, a sports-league management product archives last season's records and starts each club with a clean slate. A developer proposes doing the same for the record that identifies each club on Claude Platform.

That record is the user profile, and for an Enterprise Frontier Safeguards (EFS) customer whom the platform still serves, it shouldn't change. If a replacement is really needed, it has to stay within the limit on changes.

Replacing a profile by deleting the old one also has side effects. Deleting removes the eligibility mark, so a club that keeps zero data retention (ZDR), which the same mark covers, first moves to a new, approved user profile. The API also refuses the delete until every workspace linked to the profile is archived, and archiving can't be undone.